**What Apify says it is**

Apify, according to its listing in the Claude marketplace on claude.com, is "the world's largest marketplace of tools for web scraping, crawling, data extraction, and web automation." The claim to be the largest comes from the listing itself. Four kinds of work are named in that description: scraping, crawling, extracting data and automating the web. Apify appears in the Claude marketplace as a plugin that can be added to Claude.